**Q: Surely an outdated timestamp just confuses things? Each turn I overwrite the old elapsed-time line in my Claude conversation history with the fresh value.**

Stop overwriting it. Prompt caching on the Claude API relies on the earlier part of the conversation, the cached prefix, matching what was sent before, and rewriting an old clock line breaks that match. Append each new reading after the newest user message, and leave every earlier reading exactly as it was sent. The history then holds a series of readings, with the current one last. The preferred form for the new reading is a new message, specifically a mid-conversation system message where the model accepts one. Otherwise, write it at the end of the newest user message.